# How to deploy a Claude Code policy with managed-settings.json

Managed settings are the Claude Code settings that your organization deploys to every developer's machine. A `managed-settings.json` file is the quickest way to get them there, and the job takes three steps.

**Step 1: Write the file.** Include the keys you have decided to enforce, using the same JSON shape as `settings.json`. Check each key's entry in the settings reference, which says whether a managed source can set it. For example:

```json
{
  "permissions": {
    "deny": [
      "Read(./.env)",
      "Read(./secrets/**)"
    ],
    "disableBypassPermissionsMode": "disable"
  },
  "allowManagedPermissionRulesOnly": true
}
```

This file adds two `Read` deny rules and turns off `bypassPermissions` mode. It also limits which permission rules from user, project and local files and from `--allowedTools` apply. Keep in mind that with `Read` rules alone, programs such as scripts and MCP servers can still open the denied files.

**Step 2: Put the file on each machine.** Use whatever tooling already places files on your fleet, and save the file in the system directory for the operating system:

* macOS: `/Library/Application Support/ClaudeCode/managed-settings.json`
* Linux and WSL: `/etc/claude-code/managed-settings.json`
* Windows: `C:\Program Files\ClaudeCode\managed-settings.json`

**Step 3: Confirm on one machine first.** Start Claude Code in a terminal and run `/status`. When the file applies, it is listed as a setting source:

```text
Setting sources: Enterprise managed settings (file)
```

Once you see that line, roll the file out to the rest of the fleet.